The `number_line` block in `lesson.json`, the content file of the `k12-lesson-plan-creation` skill (anthropics/k12-teacher-skills), draws a number line from `min`, `max`, `ticks` and optional `marks`. If `ticks` is omitted, the line defaults to 10 evenly spaced segments. With `ticks: 0`, it is a bare line showing only the `min` and `max` end labels and no tick marks, for students to partition themselves.

```
{type: number_line, min, max, ticks?, marks[]?}
```